A state machine that advances on each incoming Claude Managed Agents (beta) webhook can end up wrong, so let the fetched resource decide your state instead. Your endpoint could see a deletion reported before the archival of the same resource (`.deleted` ahead of `.archived`), or learn of `session.status_idled` before a `session.outcome_evaluation_ended` that actually came earlier. Both cases follow from the lack of any ordering guarantee on webhook delivery.